If `AZURE_TENANT_ID`, `AZURE_CLIENT_ID` or `AZURE_FEDERATED_TOKEN_FILE` is missing from an AKS pod meant to call the Claude API through Entra Workload Identity, check two parts of the pod spec. The `azure-workload-identity` webhook injects those variables once both requirements are met. First, `serviceAccountName` must point to the Kubernetes service account annotated with the managed identity's Client ID. Second, the pod must carry the label `azure.workload.identity/use` with the value `"true"`:

```yaml
metadata:
  labels:
    azure.workload.identity/use: "true"
spec:
  serviceAccountName: claude-inference
```